A session that is waiting for the client's decision on a tool call also reports itself as idle. For that reason a Java loop tailing a Claude Managed Agents session (beta) inspects why the session went idle before leaving the stream. If the client is being waited on, the loop keeps going and responds to every paused call where that call's event is handled. Any other reason ends the loop. The waiting case carries the stop reason `requires_action`, tested with `isRequiresAction()`:

```java
for (var event : stream) { // Java SDK 3.3.0+
    if (event.isSessionStatusIdle()
            && !event.asSessionStatusIdle().stopReason().isRequiresAction()) break;
}
```